**Q: Video models were already producing good shots. What was actually broken that Runway needed an agent to fix?**

Direction was the gap. Anthropic's case study on Runway explains that customers could get a strong shot from one media model but not a finished piece. A brand, agency or creator making a 30-second spot with AI still moved across five or six tools: a language model wrote the script, an image model made keyframes, a video model handled each shot, audio models supplied voice and music, and an editor cut it together. Many handoffs between these tools were manual and dropped context. Characters drifted, aspect ratios broke and voiceovers stopped matching the cut.